**A conversation on a new engineer's first day**

Priya had been handed a client for Claude Managed Agents, which is in beta under the header `managed-agents-2026-04-01`. Marco explained the setup: a session with async tools, plus their own client that answers the session's tool calls.

"What do async tools change?" she asked.

"Scripts and calls can stay open for a long time, and we manage the session meanwhile. Picture a deploy 10 minutes in. The user asks how far it got, then cancels it."

"And if our connection drops? I'd read the newest idle event and answer what it lists."

"That list can be short," Marco said. "A call can be waiting on us while its thread is `running`, so the latest idle event might leave it out. We follow the usual steps for reconnecting without missing events, but we don't skip the calls in the history. We list the threads, then list each thread's events from the start."

"From the start? We store the last event we read."

"We don't resume from it. An event can become readable later than one that follows it. Pick up from that bookmark and the late one may sit behind us, unread."

Priya saw a risk. "Rereading everything means we find calls we already began. We could deploy twice."

"So we keep our own record of the calls we started and check the remaining calls against it. A recorded call is never started again. We send its result once we have it."

"What if the process died and took the work with it?"

"Then we send an error result saying the outcome is unknown."